Henrik teaches secondary-school chemistry and wants to build a skill that turns his lesson notes into quizzes. A friend described doing this in Claude Code with many tests running at once, but Henrik only uses Claude.ai and wonders whether the process is entirely different there.

The skill-creator skill, part of Anthropic's anthropics/claude-plugins-official repository, says the core workflow on Claude.ai is the same: draft → test → review → improve → repeat. What changes is some of the mechanics, because Claude.ai doesn't have subagents, the separate agents Claude otherwise spawns to run test cases independently and in parallel.

For Henrik, Claude runs test cases one at a time itself, skips baseline runs, quantitative benchmarking and blind comparison, and relies on his qualitative feedback. The iteration loop continues as usual: improve the skill, rerun the test cases and ask for feedback.